The La Growth Machine extension for Claude treats usage analytics as opt-out, meaning that an analytics event is sent with each tool call until the user turns this off. Its listing gives two ways to do so. The user can enable the "Disable usage analytics" toggle, or apply this setting:

```
LGM_DISABLE_TELEMETRY=true
```

Either one stops all analytics requests.